**Q: I'm new to MCP extension repos. Why does a Stable extension have a date-named folder next to a `draft` folder, and can the dated one change under me?**

The date is a core protocol revision. SEP-3392, the Model Context Protocol's Extension Lifecycle process (created 2026-09-25), publishes a Stable extension as revisions keyed to core protocol revisions, for example:

```
specification/stable/<name>/2026-07-28/
specification/stable/<name>/draft/
```

The dated directory is a published snapshot, and `draft/` collects proposed changes that are not yet in effect. A published revision is immutable, so the requirements you implement from `2026-07-28/` stay fixed. The one exception is editorial: fixes that do not change the requirements on any implementation MAY be made to a published revision at any time. The wording may therefore be edited, but what your client or server must do remains the same.